A farm-equipment dealer deploys its parts-lookup agent from a build pipeline, while a separate status page displays the agent's current setup and past revisions. The developer needs to know which permission goes where. Claude Platform on AWS defines five IAM actions for agents, all under the `aws-external-anthropic` prefix. The pipeline uses `CreateAgent` for `POST /v1/agents` and `UpdateAgent` for `POST /v1/agents/{id}`. Retiring an agent takes `ArchiveAgent`, which authorizes `POST /v1/agents/{id}/archive`; agents can be archived but not hard deleted. The status page needs the two read actions. `ListAgents` covers `GET /v1/agents`, and `GetAgent` covers both `GET /v1/agents/{id}` and `GET /v1/agents/{id}/versions`, so version history comes with it.